Tokens get spent twice when a Claude Code session with a running dynamic workflow is backgrounded too early. Claude has to relaunch the workflow in the background session, and any of the workflow's subagents that hadn't finished restart from the beginning. Claude Code warns about this: using `/background` or the `←` key while such subagents are active brings up the `Background this session?` dialog, which gives their count. To let them complete before the session moves to agent view (currently in research preview), choose `Stay`.